**Changing conversations while Claude Code is already open**

Suppose you are in the middle of one Claude Code CLI conversation and need to move to another saved conversation for a different task. Claude Code calls these saved conversations sessions, and it lets you switch from the active one to another from within. The command to enter at the prompt for that switch is `/resume`:

```text
/resume
```